**I saw that the MCP feature deprecation policy is marked Final. Does that mean every detail got settled?**

No. SEP-2596, the Specification Feature Lifecycle and Deprecation Policy for the Model Context Protocol (MCP), is a Final Process SEP created on 2026-04-17, and it left four questions unresolved:

1. How long Tier 1 SDKs must support a given specification revision.
2. Where telemetry for the "negligible adoption" deprecation criterion should come from.
3. Whether features should have maturity tiers instead of one uniform window.
4. Whether the protocol itself should carry a wire-level deprecation signal.

Keep in mind that a Final SEP is a historical record of the design as accepted. Later protocol changes are not reflected in it, so the current MCP specification and its changelog are the authority for requirements.